**Helpers that match the session's overridden agent**

You create a Claude Managed Agents (beta) session with agent configuration overrides and want the helpers to run under those same changes. Referencing helpers by ID won't achieve it, because overrides leave such entries untouched. Overrides do extend to copies of the session's own agent. To make copies available for handed-off work, add this entry to `predefined_agents` in a `multiagent` block of type `multiagent_20261001` (not usable on Amazon Bedrock):

```json
{ "type": "self" }
```